The preparer of a fund's regulatory filing can be handed assembled data and a draft comparison with the previous filing, both produced by agents. This applies to filings such as Annex IV reports under the AIFMD in the UK and EU, or Form PF and Form ADV in the US. The workflow comes from Anthropic's guide "The AI investment firm", in the use case "Tracking margin and cash, and supporting regulatory filings".